**Q: We've long routed Claude Code through Amazon Bedrock, and one team uses an LLM gateway. What happens to those setups now that our Claude Enterprise org has the HIPAA configuration?**

They remain available, but those sessions run without the HIPAA configuration and aren't covered under your Business Associate Agreement (BAA) with Anthropic. This holds for Claude Code run through any of these:

- Amazon Bedrock
- Google Cloud's Agent Platform
- Microsoft Foundry
- An LLM gateway
- A custom base URL

Claude Code (local mode), meaning the terminal or the Code tab of Claude Desktop on a member's own computer, is covered only when Claude Code connects directly to Anthropic. Keep protected health information (PHI) out of sessions that go through a cloud provider, a gateway or a custom base URL.